Claude Opus 5.6 (`claude-opus-5-6`) and Claude Opus 5.5 (`claude-opus-5-5`) are accepted by the same executors in the beta advisor tool, where an executor model performs the task and an advisor model guides it. They differ in data handling. Opus 5.6 is a Covered Model, which requires 30-day data retention unless the organization qualifies to use Covered Models with zero data retention. Opus 5.5 is not one. For an organization unable to meet the Opus 5.6 requirement, Opus 5.5 is the advisor to pick.